**Same code, different results**

Darnell, a QA engineer at a logistics firm, compares two vulnerability reports on identical code and sees that they don't match. His old pattern-matching tool gave the same list every time, so he starts drafting a bug report.

For Claude Security, which is in beta on Enterprise plans and whose scans are powered by a Claude Mythos model, this variation is expected. Scans are stochastic by design, so two runs over the same code can return different results. A traditional static analyzer applies fixed pattern matches. Claude Security uses an agent that reasons over the context of the code and adapts its analysis to each run. That approach supplies the depth needed to catch logic-level vulnerabilities. Darnell doesn't need to file the report, and he shouldn't write a test that expects identical output from repeated scans.